**Q: Which imports and which headers do I need so that a no-SDK Claude API call in Python carries my OpenTelemetry trace context? I keep getting the module path wrong.**

The class is `TraceContextTextMapPropagator`, and it lives in `opentelemetry.trace.propagation.tracecontext`. The whole pattern has three steps: import the class, build the headers, and inject the context.

```python
import os

from opentelemetry.trace.propagation.tracecontext import TraceContextTextMapPropagator

headers = {
    "x-api-key": os.environ["ANTHROPIC_API_KEY"],
    "anthropic-version": "2026-10-21",
    "content-type": "application/json",
}
TraceContextTextMapPropagator().inject(headers)
```

Three headers are written by hand: `x-api-key`, read from the `ANTHROPIC_API_KEY` environment variable, `anthropic-version` set to `2026-10-21`, and `content-type` set to `application/json`. The last line adds a fourth, `traceparent`, taken from the active span. Pass the finished dict to your HTTP client when you send the raw request.